**Recording how a company metric is calculated**

A metric in a company-specific data skill should be written up with its exact calculation, including column references, alongside a plain English explanation, a human-readable name, the tables its data comes from, and any edge cases, exclusions or gotchas. Those five items carry the labels Formula, Definition, Metric Name, Source Table(s) and Caveats. They form the metrics documentation standard that the data-context-extractor skill, from the data plugin in Anthropic's anthropics/knowledge-work-plugins repository, sets for the reference files it generates.